An accountant who taught himself Python is scripting a review of vendor invoices with Claude on Amazon Bedrock. His draft labels each PDF with its whole filename, such as `invoice.pdf`, and he wants to check that this is the expected label before running the batch.

In the `"document"` object that carries a PDF to Claude on Amazon Bedrock, the required `"name"` field holds the filename without its extension. A file called `earth.pdf` gets the name `"earth"`, so his `invoice.pdf` becomes `"invoice"`. The file type is stated separately, in the `"format"` field, which is set to `"pdf"`, and the `"source"` field holds the bytes:

```python
with open("./invoice.pdf", "rb") as f:
    file_bytes = f.read()

content = [
    {"document": {"format": "pdf", "name": "invoice", "source": {"bytes": file_bytes}}},
    {"text": "What is the total amount due?"},
]
```